Six steps make up a typical exchange with the Claude API memory tool on a Claude 4 or later model:

1. The user makes a request.
2. Claude calls `view` on `/memories`.
3. The application returns the directory listing.
4. Claude calls `view` on the relevant files.
5. The application returns their contents.
6. Claude uses that memory to respond.

Claude's calls are `tool_use` blocks, and the application's replies are `tool_result` blocks, since the tool is client-side.